Owen's team wants the linter run after each change Claude Code makes to a file. So far Owen has been typing "now run ESLint" after every edit, and he misses it on busy days. He wants it to happen every time without asking.

The feature for that is a hook. A Claude Code hook runs something when Claude Code reaches a lifecycle event, and it is meant for automation that must run on every matching event. The thing it runs can take five forms: your script, an HTTP request, an MCP tool call, a prompt, or a subagent.

For Owen, the matching event is a file edit and the action is ESLint. He writes a hook that runs ESLint after every file edit, so the check is triggered by the event and no longer waits for his reminder.